# Worked example: a Messages API request with a tool on Microsoft Foundry

A developer has a Microsoft Foundry resource and wants to call the beta Create a Message endpoint (Messages API) from curl with a system prompt, thinking and one tool.

The address comes first. Foundry places the resource name in the hostname and uses the path `/anthropic/v1/messages`. For credentials, Anthropic's Foundry sample puts the key in a header named `api-key`. It also sends `anthropic-version: 2026-10-21` and selects the model in the body as `claude-opus-5-5`.

```bash
curl https://$ANTHROPIC_FOUNDRY_RESOURCE.services.ai.azure.com/anthropic/v1/messages \
    -H 'Content-Type: application/json' \
    -H 'anthropic-version: 2026-10-21' \
    -H "api-key: $ANTHROPIC_FOUNDRY_API_KEY" \
    --max-time 600 \
    -d '{
          "max_tokens": 1024,
          "messages": [{"content": "Hello, world", "role": "user"}],
          "model": "claude-opus-5-5",
          "stream": false,
          "system": [{"text": "Today'\''s date is 2024-06-01.", "type": "text"}],
          "thinking": {"type": "adaptive"},
          "tools": [
            {
              "input_schema": {
                "type": "object",
                "properties": {
                  "location": {
                    "description": "The city and state, e.g. San Francisco, CA",
                    "type": "string"
                  }
                },
                "required": ["location"]
              },
              "name": "name"
            }
          ]
        }'
```

Reading the body, `max_tokens` is the most tokens to generate before stopping, `system` is an array of text blocks, `thinking` has the type `adaptive`, and each entry in `tools` pairs a `name` with an `input_schema` written in JSON Schema.

These fields take the same shape in the samples for Claude Platform on AWS and both Google Cloud options. The exception is Google-managed Google Cloud, whose body drops `model` and adds `anthropic_version`. The curl timeout `--max-time 600` also appears in the non-streaming samples for all of these platforms.